**Does the Claude API heartbeat endpoint for self-hosted environment work support anything like compare-and-swap?**

It supports optimistic concurrency through `expected_last_heartbeat`, an optional string query parameter on the beta Record Heartbeat endpoint (`POST /v1/environments/{environment_id}/work/{work_id}/heartbeat`). Supplying it makes the update conditional: when the work item's actual `last_heartbeat` differs from the value you sent, the server answers 412 Precondition Failed.

One exception applies. If the work item is in the `stopping` or `stopped` state, the server skips the comparison entirely. The pre-built environment worker in the SDKs and CLI calls this endpoint on its own, so direct calls aren't required.